Consider a travel-planning chat in which the last few exchanges should survive word for word after older history is summarized. Threshold compaction, a beta feature of the Claude Messages API (header `compact-2026-01-12`), normally writes its summary at the token threshold and carries straight on into the answer, which leaves no moment to insert anything. To get that moment, whether for recent messages or for a message giving specific instructions, the developer changes `pause_after_compaction` in the `compact_20260112` edit from its default of `false` to `true`. The API then halts after the summary.